**Q: Can I call my skill "Brand Guidelines (v2)" in the header block of SKILL.md? And how long can the summary be?**

That name won't meet the format. The header block of a custom Claude skill's `SKILL.md` is YAML frontmatter, and it has two required fields:

- `name`: lowercase alphanumeric characters with hyphens, up to 64 characters.
- `description`: a brief description of what the skill does, up to 1024 characters.

Capital letters, spaces and parentheses fall outside the `name` rule, so write it like this:

```yaml
---
name: brand-guidelines-v2
description: Applies the company's colors and typography to documents and slide decks.
---
```

Both fields must be present. They form the skill's metadata, which is always visible to Claude, while the instructions load only when the skill is relevant.